**Q: Since Anthropic's 3-statement-model skill sticks to blues and greys, I take it a cell linking to another tab just gets black text like any other formula?**

Not quite. The blue-and-grey limit applies to cell fills, and cross-tab links have their own font color. In the default palette of the 3-statement-model skill (anthropics/financial-services), data cells come in three styles:

- Input cells, meaning historicals and assumption drivers, use blue `#0000FF` font on light grey `#F2F2F2` or white fill.
- Formula cells use black font on white.
- Cross-tab links use green `#008000` font on white.

This scheme is the default, and it gives way if the user specifies otherwise or the template has a color scheme of its own.